Four display modes cover the previewable files in the claude-api skill's full eval viewer, and each file has a Hide/Show toggle. Pictures and vector graphics are drawn inline, structured data and plain text sit inside a `<pre>`, documents use the browser's native PDF viewer, and web pages load in a scrollable iframe that is sandboxed. A runner for a Claude app selects the mode through the attachment's `kind`: `image` or `svg`, `json` or `text`, `pdf`, and `html` respectively.